The security policy of the Anthropic SDK for Rust (anthropics/anthropic-sdk-rust) follows coordinated disclosure. Under it, Anthropic will publish a security advisory on GitHub after a fix is available. Reporters, for their part, are asked to refrain from public disclosure until a fix has been released or 90 days have passed from the initial report, whichever comes first.